**Q: Enterprise owner here. I've downloaded the single-cell-rna-qc zip. Where do I add it for the organization in Claude.ai?**

Open your organization's skills and plugins, select the add button at the top, and upload the skill zip file. This is the route for Organization Owners on Team and Enterprise plans who want to add single-cell-rna-qc, the skill that lets Claude perform quality control on single-cell RNA-seq data. One check comes before the upload: in Organization settings, search for "Skills", click the first result, and confirm that the switches for skills and for code execution are both on.